Four ski resorts under one owner each buy cloud services from a different vendor. A contractor building a shared snow-report writer has tuned her prompts on Claude Opus 4.8 and worries that she'll need another model for some of the resorts.

Claude Opus 4.8, a legacy model that is still active, can be reached through seven platforms:

- Claude API
- Amazon Bedrock
- Amazon Bedrock (bedrock-runtime)
- Claude Platform on AWS
- Claude Models on Google Cloud (Google managed)
- Claude Models on Google Cloud (Anthropic managed)
- Microsoft Foundry

A resort on AWS has three routes, one on Google Cloud has two, and one using Microsoft has Foundry. She should check the ID for each deployment. Most platforms use `claude-opus-4-8`, but Amazon Bedrock uses `anthropic.claude-opus-4-8` and the bedrock-runtime route uses `global.anthropic.claude-opus-4-8`.